**"New artifact" is grayed out, and I can't edit an artifact shared with me**

*A teammate shared an artifact with me as Editor, but I can't edit it. "New artifact" is also gray and says "Contact your admin to request access to this feature." We're on Claude Enterprise.*

Both symptoms point to a custom role without the Artifacts capability. Users who lack it can't create, edit, publish, or share artifacts, and they may see that grayed-out option and tooltip on the web and in Claude Desktop.

You can still open artifacts shared with you, comment, and change their data at the sharing level you were given, up to Contributor. An Editor share gives you Contributor access at most, which means using the artifact, saving entries, and commenting. Ask your admin for the capability.